Without any SDK, a hobbyist's concert-alert bot sends raw HTTP requests that ask Claude to read a venue's listings page. While commenting the code, the hobbyist wants to note accurately which call the page-reading feature's data handling terms describe.

The feature is the web fetch tool, and its terms apply to the `/v1/messages` endpoint used with the `web_fetch` tool, as in this request body:

```json
{
  "model": "claude-opus-5-6",
  "max_tokens": 4096,
  "messages": [
    {"role": "user", "content": "List upcoming shows at https://example.com/venue"}
  ],
  "tools": [
    {"type": "web_fetch_20250910", "name": "web_fetch"}
  ]
}
```

For such a call, web fetch is eligible for zero data retention (ZDR), with restrictions for Covered Models, and it is not HIPAA eligible. Versions from `web_fetch_20260209` onward are not eligible for Legacy ZDR or EFS ZDR by default because they use dynamic filtering, which filters fetched content with code. Website publishers might also retain fetched URLs and request metadata under their own policies.